**Q: Can I keep one MCP server's tools always available in Claude Code? And what happens if a server hiccups while starting?**

Claude Code 2.1.121 addressed both points for MCP servers, the servers that supply tools to Claude Code. It added an `alwaysLoad` option to the MCP server config. When `alwaysLoad` is `true`, all tools from that server skip tool-search deferral and are always available. For startup problems, the same release made MCP servers that hit a transient error during startup retry automatically, up to 3 times. Previously, a server that hit such an error stayed disconnected.